The same pair of numbers can break a rule on one Claude API extended thinking request and fall outside it on another. Take a fixed thinking budget of 10,000 and an equal token limit. With interleaving in effect, so that Claude thinks after tool results, the comparison doesn't apply. Without it, the API answers with a 400 `invalid_request_error` until the limit goes up or the budget comes down. The message states the rule: `max_tokens` must be greater than `thinking.budget_tokens`.